Wedding season is over, and a solo developer is putting his seating-chart assistant aside to spend the next month on a holiday gift recommender. Both products use the Claude API, each in its own workspace with its own saved login. He no longer remembers what he named those logins, and he wants every plain command to use the gift recommender's from now on.

Anthropic's `ant` CLI calls a saved login a profile and has one subcommand for each need. `ant profile list` lists the profiles for inspection and marks the active one with `*`. `ant profile activate <name>` switches the default.

```sh
ant profile list
ant profile activate gifts
```

Commands that name no profile then fall back to `gifts`. An exported `ANTHROPIC_API_KEY` or `ANTHROPIC_AUTH_TOKEN` still overrides the activated profile, so `ant auth status` is the way to confirm which source won.